**Need a cURL command to test my Compliance Access Key against Security posture activities. Which header takes the key?**

Put it in `x-api-key`. This command asks the Compliance API Activity Feed for attestation updates created on or after October 20, 2026, oldest first, with a `limit` of 5000:

```bash
curl --fail-with-body -sS -G \
  "https://api.anthropic.com/v1/compliance/activities" \
  -H "x-api-key: $ANTHROPIC_COMPLIANCE_ACCESS_KEY" \
  -H "anthropic-version: 2026-10-21" \
  --data-urlencode "activity_types[]=org_security_control_attestation_updated" \
  --data-urlencode "created_at.gte=2026-10-20T00:00:00Z" \
  --data-urlencode "order=asc" \
  --data-urlencode "limit=5000"
```

Change `created_at.gte` to the earliest time you care about. The key has to cover the organization and carry either `read:compliance_activities` or `read:org_audit`. If `data` comes back empty, that is still a valid response: the feed stays empty until someone makes or changes an attestation.